No fixed processing order applies to asynchronous batch requests sent to Claude: they can run in any order, and several can run at once. A developer who submits many requests with an identical cached prefix therefore cannot count on every one of them reading from the cache. For this reason prompt caching with the Message Batches API is supported, but its cache hits are best-effort rather than guaranteed.